**Q: My client hits little problems while reading people's `SKILL.md` files. I don't want to swallow them silently, but I also don't want to break things over nitpicks. What's the recommended handling?**

Record the diagnostics and keep loading. An Agent Skills client should retain what it notices during parsing and validation so that the information can be shown to the user. A debug command, a log file or the UI are all suitable places to surface it.

Cosmetic issues shouldn't block a skill. A name that differs from its parent directory, for instance, earns a warning and the skill loads. More serious faults, namely a missing or empty description or completely unparseable YAML, cause the skill to be skipped, and those errors should be logged as well.